Halfway through a long translation job for a subtitle service, the developer tires of approving each step and edits the agent so that its tools run freely. New jobs sail through, yet the job already in progress keeps pausing.

This is how permission policies work in Claude Managed Agents (beta). They live in the agent's `tools` configuration (`Tools` in C# and Go), set when the agent is created. You can change them later by updating the agent, but the update applies only to sessions created afterward. A running session keeps the toolset configuration it was created with, so the translation job still uses `always_ask`, where each call waits for approval.

To change the job in progress, update that session's tools. Updating the agent covers future sessions, and updating the session covers the existing one.